`betaZodTool` creates a runnable tool from a Zod schema in the Anthropic TypeScript SDK. Import it from `@anthropic-ai/sdk/helpers/beta/zod`, and import `z` from `zod/v4`. It takes a `name`, an `inputSchema`, a `description` and a `run` function. Awaiting the beta `toolRunner()` method returns the final message.

```ts
import Anthropic from '@anthropic-ai/sdk';
import { betaZodTool } from '@anthropic-ai/sdk/helpers/beta/zod';
import { z } from 'zod/v4';

const anthropic = new Anthropic();

const weatherTool = betaZodTool({
  name: 'get_weather',
  inputSchema: z.object({
    location: z.string(),
  }),
  description: 'Get the current weather in a given location',
  run: (input) => {
    return `The weather in ${input.location} is foggy and 60°F`;
  },
});

const finalMessage = await anthropic.beta.messages.toolRunner({
  model: 'claude-sonnet-5-6',
  max_tokens: 1000,
  messages: [{ role: 'user', content: 'What is the weather in San Francisco?' }],
  tools: [weatherTool],
});

console.log(finalMessage.content);
```